An analyst at a game studio is moving from the tools team to the live operations team, and Tomás, who maintains the studio's infrastructure files, plans to edit one line so that her access follows her. He wonders whether the existing membership will simply be changed. It will not. In the `anthropic_workspace_member` resource of the Anthropic Terraform provider (`anthropics/anthropic`, in public beta), `workspace_id`, the ID of the Workspace, cannot be updated in place. A new value replaces the resource: the old one is destroyed and a new one is created.

The same rule covers `user_id`, the ID of the User. If Tomás later swaps in another person's ID so that a colleague takes over the analyst's spot, that edit also destroys and re-creates the resource. Both arguments are required strings.